To have the server fall back to Claude Opus 4.8 when Claude Fable 5.2 refuses a request, Anthropic Ruby SDK code needs three things. The call must be the beta messages call. The backup model is listed as `fallbacks: [{model: "claude-opus-4-8"}]`. Finally, the request carries the beta header `server-side-fallback-2026-07-01`, passed below through `betas:`.

```ruby
client.beta.messages.create(
  betas: ["server-side-fallback-2026-07-01"],
  model: :"claude-fable-5-2",
  fallbacks: [{model: "claude-opus-4-8"}],
  max_tokens: 16000,
  messages: [{ role: "user", content: "Summarize the key points" }]
)
```